# Incident Review: A Nightly Claude API Job That Never Read Its Cache and Crashed on Rate Limits

This illustrative review covers a Python job that asks many questions about one large manual, using Claude API prompt caching. Caching is a prefix match, so a change of any byte in the prefix invalidates everything after it.

**Finding 1: no cache hits.** The team logged three fields from `response.usage`:

- `cache_creation_input_tokens` counts tokens written to the cache, at about 1.25x cost.
- `cache_read_input_tokens` counts tokens served from the cache, at a reduced price that depends on the model.
- `input_tokens` counts uncached tokens, billed in full.

The read count was zero on every repeated request, although the prefix was meant to be identical. That pattern points to a silent invalidator. The usual suspects are `datetime.now()` or a UUID in the system prompt, unsorted `json.dumps()` output, and a tool set that changes between requests. Here a fresh UUID had been placed in the system prompt, and the fix was to remove it.

**Finding 2: no error handling.** An uncaught rate limit ended the run. The call now lists specific exceptions first, the general status error next, and network failures last:

```python
try:
    response = client.messages.create(...)
except anthropic.BadRequestError as e:
    print(e.message)
except anthropic.RateLimitError as e:
    retry_after = int(e.response.headers.get("retry-after", "60"))
    print(f"Wait {retry_after}s")
except anthropic.APIStatusError as e:
    if e.status_code >= 500:
        print("Server error, retry later")
    else:
        print(e.message)
except anthropic.APIConnectionError:
    print("Network error")
```

The wait comes from the `retry-after` header in seconds, with 60 as the fallback when the header is absent.